**`checkNever`**

`checkNever` is a function in `src/internal/utils/values.ts` of anthropics/anthropic-sdk-typescript. It takes a `never`, so the call stops compiling when a known member of a union is left unhandled, and it does nothing at runtime. The repository's CLAUDE.md tells contributors not to throw on an unknown union member. They handle the known cases in a `switch` and, where a missed member would cause a bug, end it with:

```ts
default: checkNever(value)
```